Before condensing a long planning conversation, Felix wants to preview how small it will become. He copies his request to the token-counting endpoint, summarizing option included, and gets no error, but the number is as large as the full history.

This is expected. The beta Messages API's `compaction` parameter, shown below, makes a call to `POST /v1/messages` summarize the conversation:

```json
"compaction": {"type": "summarize"}
```

`POST /v1/messages/count_tokens` accepts the same parameter and ignores it. The count it returns is for the conversation in `messages` as sent, so Felix's number is the size before summarizing, and it does not predict the size afterward. Summarizing happens only on `POST /v1/messages`, where the response holds the `compaction` block with `stop_reason` `"compaction"`.